**"It's a list, so why doesn't `List*` work?"**

*Role has `aws-external-anthropic:List*` on Claude Platform on AWS. Enumerating skills and agents is fine. Enumerating their versions is not allowed. Bug?*

It's the intended mapping. A version list is authorized by the `Get` action of the resource it belongs to:

```text
GET /v1/skills                ListSkills
GET /v1/skills/{id}/versions  GetSkill
GET /v1/agents                ListAgents
GET /v1/agents/{id}/versions  GetAgent
```

`ListSkills` and `ListAgents` reach only the top-level collections. Add the AWS IAM action `GetSkill` for skill versions and `GetAgent` for the versions of a Claude Managed Agents agent. `GetSkill` grants more than the list: it also authorizes downloading a version's content from `GET /v1/skills/{id}/versions/{version}/content`.